**Resolving `credential_host_restricted` for a needed host**

`credential_host_restricted` (status `400`) on a credential request to the Claude Tag API (beta, Claude Enterprise organizations only) points to a domain entry that blocks a host. If the credential needs the host:

1. List your Bundles and read each one's domain entries.
2. Find a block entry matching the host. Entries that require approval appear as block entries too.
3. If lifting the block is safe wherever that entry's Bundle applies, update the entry to list only hosts that must stay blocked, replacing any wildcard that covers yours. Delete the entry if none remain.

Make the change in claude.ai if the API refuses it.